**I'm a new clinic student, and a classmate told me that the one `/draft` command in Anthropic's law school clinic plugin covers forms too, like an eviction answer or an asylum application. Is that true?**

Yes. In the legal-clinic plugin (Claude for Law School Clinics) of Anthropic's GitHub repository anthropics/claude-for-legal, `/draft` handles first-draft generation for all clinic documents. That includes form population, meaning filling in forms such as asylum applications, eviction answers and protective order petitions. The command uses practice-area templates and jurisdiction-aware formatting. You run it as `/draft [document type]`, and the full workflow is written out in `skills/draft/SKILL.md`.

What you get is a first draft. The plugin's README says that every output is a draft for student analysis and attorney review: you reason through it, and a supervising attorney reviews it.